# How to Run the Claude Science Reviewer in a Chat

The Reviewer is the Claude Science feature that has Claude check its own work. It applies after Claude has run code with Claude Science, so start it once an analysis has executed something.

**Before you start:** Claude Science must be turned on for your account. On Pro, Max, and Ultra plans, go to claude.ai/science, select **Turn on Claude Science**, and follow the set-up steps. On Team and Enterprise plans, an Owner sets it up first in **Organization settings > Claude Science**. Members then turn it on at claude.ai/science, unless an Owner installed it for them.

**Steps:**

1. Work through your question in a Claude chat and let Claude clean the data and run its code with Claude Science.
2. Open the chat's activity panel.
3. Run the Reviewer from that panel.

**If you work in Cowork instead of chat:** Organizations with zero data retention for Claude Code can't use Claude Science in chat, and some Team and Enterprise organizations keep **Chat and Cowork unified** off. Where those organizations use Claude Science in Cowork, the Reviewer starts differently. Begin a new Cowork task in the Claude desktop app, version 19.56994.0 or later, and after Claude has used Claude Science, select **Review** in the task's side panel.

**After the review:** Claude can make mistakes, and the Reviewer is Claude checking Claude. Check the results yourself before you depend on them for research, for a publication, or for a decision.